For a live demo of a recipe-writing agent, an engineer has been juggling two terminal windows: one to watch output, one to send a request. He wants a single script.

Anthropic's `ant` CLI can drive a Claude Managed Agents (beta) session, a running agent task, from one shell loop. Process substitution holds the event stream on a file descriptor while the script continues. The script waits briefly, sends the message, reads events line by line, and closes the descriptor. This needs `ant` 2.14.1 or later and `jq`.

```sh
exec {stream}< <(ant beta:sessions:events stream --session-id "$SID" \
  --transform '{type,text:content.#(type=="text").text,err:error.message}' --format jsonl)
sleep 1
ant beta:sessions:events send --session-id "$SID" \
  --event '{type: user.message, content: [{type: text, text: "Write a soup recipe"}]}' > /dev/null
while IFS= read -r -u "$stream" event; do
  case $(jq -r .type <<<"$event") in
    session.status_idle|session.status_terminated) break ;;
    agent.message) jq -r '.text // empty' <<<"$event" ;;
  esac
done
exec {stream}<&-
```

`$SID` holds the session ID.